**Prompt experiments run next to our customer-facing app. Better layout?**

*Small startup, everything on the Claude API goes through one place. I'd like tinkering walled off from what customers hit.*

Split your environments into workspaces, which are Claude Platform's way of separating API usage inside one organization. A common arrangement uses three:

| Workspace | Used for | Limits |
| --- | --- | --- |
| Development | Testing and experimentation | Lower rate limits |
| Staging | Pre-production testing | Production-like limits |
| Production | Live traffic | Full rate limits, with monitoring |

Your prompt experiments belong in Development and the customer app in Production, with Staging as the step between them. Workspace limits can hold a workspace below your organization's limits but can't raise them, and organization-wide limits always apply.